**Q: I figured the Economic Buyer in the Common Room plugin's personas is the person who uses the product every day and pushes for it internally. Do I have that right?**

You're describing the Champion. The Spark persona classification, a set of five contact roles in the Common Room plugin's Contact Signals Interpretation Guide, defines a Champion as a daily user who advocates internally. An Economic Buyer is the person who holds budget authority, and that person may not use the product directly. A third persona worth separating from both is the Technical Evaluator, who evaluates fit and integration and influences technical decisions. The guide ties internal advocacy to the Champion, budget to the Economic Buyer, and technical influence to the Technical Evaluator.